Connect once, not per call: a self-hosted Claude Managed Agents (beta) worker that serves tools wrapped from a Model Context Protocol (MCP) server opens its session at startup and keeps that single session until it exits. In Python, the transport, the session and the Anthropic client open together:

```python
async with (
    streamable_http_client(MCP_SERVER_URL) as (read, write, _),
    ClientSession(
        read, write, read_timeout_seconds=timedelta(seconds=60)
    ) as mcp_session,
    AsyncAnthropic(auth_token=environment_key) as client,
):
    await mcp_session.initialize()
    listed = await mcp_session.list_tools()
```

Should a tool call hang, it comes back as an error result rather than stalling, thanks to `read_timeout_seconds`.